To test a new proxy before a rollout, Bram edited the local configuration file on his own managed laptop and restarted Claude. The new address never took effect, although the JSON was valid.

The laptop's managed policy is overriding him. In Claude Desktop on 3P (1.44121.1 or later), when an MDM profile or registry policy sets either `egressProxyUrl` or `egressProxyPacUrl`, the two keys that pin a proxy, the app ignores both keys in a local configuration file. A profile that sets only the PAC script key therefore also cancels a local `egressProxyUrl`.

The profile doesn't even have to mention a proxy. Some other keys in it, such as `disableAutoUpdates`, have the same effect. Bram should check the profile or registry policy for such keys and, if any is present, set his test proxy in that policy, then quit and reopen Claude Desktop.